**`match: {}` as the base layer in Claude apps gateway policies**

`match: {}` is the catch-all policy in the `managed` block of a Claude apps gateway's `gateway.yaml`, and the gateway treats it as a base layer. Any key that another policy leaves unset is inherited from it, so a per-role entry states only its differences from the organization default. Keys that a role does set merge by type. The allow-lists `availableModels` and `permissions.allow` fully replace the base's lists. The record-typed keys `env`, `modelOverrides`, and `skillOverrides` shallow-merge: the role's entries override, and the remaining entries come from the base.